Sorting feedback into categories helps a program only if the program can read the result. On Claude Platform, the way to get that is to include a JSON schema in the request so that Claude answers in JSON matching it. A remark praising a product but complaining about slow delivery then comes back as fields, for example a category and a sentiment, that code can act on. The feature that provides this behavior is called structured outputs.